`anthropic_beta` is the array in the request body that carries the `interleaved-thinking-2025-05-14` beta on Amazon Bedrock (`bedrock-runtime`):

```json
"anthropic_beta": ["interleaved-thinking-2025-05-14"]
```

The beta lets Claude models such as Claude Opus 4.5 think between tool calls under the deprecated extended thinking setting. The Claude API, Amazon Bedrock (`bedrock-mantle`), Claude Platform on AWS, and Claude Models on Google Cloud (Anthropic managed or Google managed) take the beta with any model and disregard it where it has no effect.